An organization-restricted key, meaning a key limited to one organization, is the way to read that organization's sign-ins and sign-outs from the Activity Feed in Anthropic's Compliance API. The `organization_ids[]` query filter is not a substitute for it. A request that uses this filter does not return activities that belong to an account.